# Questions and answers: Claude Code tool refusals across versions and setups

**A subagent with a mistyped `tools` list used to start. Why is it refused now?**
Before Claude Code v2.1.208, a subagent whose `tools` entries all failed to match was launched with no tools, and its result could be empty or confusing. From that version on, Claude Code stops the launch with "Agent would be spawned with zero tools".

**Did a `Read` deny rule always stop Claude from changing a file?**
No. Before v2.1.208, edits were blocked only by an `Edit` deny rule. Before v2.1.228, a `Read` deny rule stopped the Edit tool and left the Write tool unblocked. Later versions refuse both tools on a matched path, while NotebookEdit stays outside `Read` deny rules.

**How is `permissions.blockWritesOutsideWorkingDirectories` turned off?**
This setting makes Claude Code refuse writes outside the session's working directories. Turning it off takes two steps: remove it from every settings file that sets it, and then restart Claude Code. Before v2.1.347, both refusal messages ended with `remove that setting` and said nothing of a restart. The newer wording includes "remove that setting and restart Claude Code".

**What if the setting isn't in any of my settings files, yet writes are blocked?**
It may have been supplied through `--settings`, or by a host application. A third possibility involves managed settings: Claude Code refuses writes outside the working directories for as long as it can't read `permissions` there. In any of these cases, ask whoever launches or manages the session.